**A timestamp as evidence that a plugin command ran**

To show that a sample command really executed, the plugin-structure skill's minimal plugin example (plugin-dev, anthropics/claude-plugins-official) pairs a fixed message with the current time. The command body has Claude output a set greeting beginning "Hello! This is a simple command from the hello-world plugin." It ends with this instruction:

```markdown
Include the current timestamp in the greeting to show the command executed successfully.
```

A user who has installed the plugin triggers it by launching `claude` and entering `/hello`. The file containing these instructions is `hello.md`, in the `hello-world` plugin's `commands/` directory.